# Choosing where to use Claude Code

Claude Code, Anthropic's coding product, can be reached from several places. The questions below match a working situation to an entry point.

**Which operating system do you run?** Claude Code is available for macOS, Linux and Windows.

**Do you work mostly at the command line?** Start in the terminal. Claude Code works there with your CLI tools, meaning the programs that you run as typed commands, and it does so alongside popular IDEs.

**Do you prefer to stay in an editor?** The integration depends on which editor you use:

- For VS Code, and also for Cursor and Devin Desktop, Claude Code offers a native extension.
- For JetBrains IDEs, it offers a terminal plugin.

**Are you working on tasks in parallel, or coding on the go?** Use a browser, the mobile app or Claude on desktop. Anthropic presents these three as suited to parallel work or on-the-go coding.

**Does the request come up in Slack?** Coding tasks can be kicked off in Slack as well.

**Is your organization on a Team or Enterprise plan?** The Claude Code product page lists Claude Code on web and mobile as available on both of these plans. The same list names Code Review, Claude Cowork, and Claude Design, Slides, and Docs as available on Team and on Enterprise. Usage limits apply.